An empty `thinking_delta`, a Claude API stream event whose `thinking` value is `""`, says nothing final about the thinking block it belongs to. The same block can carry text as well, so the event isn't evidence that the block is empty. Deltas with text are uneven in size: the stream processes content in batches, which can put large chunks of thinking text between smaller ones.